Resending a project deletion immediately after a 429 is too soon. A Claude Enterprise client calling the Compliance API's Delete project endpoint on a project in claude.ai's new projects experience first confirms that the response has no `x-should-retry: false` header, since that header means stop. It then pauses for no less than a number of seconds that the response states, repeats the call, and backs off on further 429s. That minimum pause is the `retry-after` value.